**Support thread: reasoning went missing after a move to a new account**

**Developer:** We copied live conversations from one account to another and resumed them on Claude Sonnet 5.6 through the Claude API. Nothing failed, yet Claude doesn't seem to use its earlier reasoning. We resend every thinking block.

**Support:** Resending everything is correct. Moving a conversation to a different account or cloud platform works the way a model switch does, and the full history should still go out. What you are seeing comes from preserved thinking, which determines the earlier thinking blocks a model can use. Claude Sonnet 5.6 is one of six models whose blocks work only in the producing account or a linked one. The other five are Claude Fable 5.2, Claude Mythos 5.2, Claude Opus 5.6, Claude Sonnet 5.5 and Claude Haiku 5.5.

**Developer:** Why was there no error?

**Support:** In an unrelated account the API drops those blocks and lets the request proceed. You aren't charged for them. A drop is also possible for blocks that came from an account that isn't in good standing.

**Developer:** Can we confirm this from our side?

**Support:** Look at `input_transformations` in the response. It lists the thinking blocks that the API dropped or let through. Also check how your platform defines your account, since that definition depends on the platform.

**Developer:** A second team uses the Claude Agent SDK. Should they expect the same quiet behavior?

**Support:** Not in every case. With the Claude Agent SDK, and with Claude Code, a conversation that comes from another organization can get a 403 error.